Some admins configuring `access_policies` for the Claude for Office add-in can't run PowerShell, yet their label-based rules still need the GUIDs of their Microsoft Purview sensitivity labels. One alternative is to open a label for editing in the Purview compliance portal and read the GUID from the URL. The other is to send `GET /security/informationProtection/sensitivityLabels` through Microsoft Graph Explorer.